# On-call runbook: a misbehaving Message Batch

Use this runbook when a job built on the Message Batches API, the asynchronous bulk interface for Messages requests, does something unexpected.

**If submission returns 413 `request_too_large`:** measure the total request size. A batch larger than 256 MB might get this error. Split the dataset into multiple batches and resubmit.

**If behavior is odd for no clear reason:** confirm that every request names a supported model, that each `custom_id` (the identifier you assign to a request) is unique within the batch, and that nobody canceled the batch.

**If outputs are attached to the wrong records:** look for code that pairs results with inputs by position. Result order is not guaranteed. Match on meaningful `custom_id` values instead.

**If only some requests failed:** inspect each request's `result` field. It reports `succeeded`, `errored`, `canceled` or `expired`, and `errored` entries include further error information. Each request is handled independently with no data leakage between them, so a failed one does not disturb its neighbors. Pass the failures to your retry logic.

**If the prompt itself is wrong:** a submitted batch cannot be edited. Cancel it and submit a corrected one. With the Python SDK:

```python
import anthropic

client = anthropic.Anthropic()

message_batch = client.messages.batches.cancel(
    "msgbatch_01HkcTjaV5uDC8jWR4ZsDV8d",
)
```

Cancellation might not take effect at once. The `processing_status` shows `canceling` first and later `ended`, and partial results might exist for requests processed before the cancellation.

**Before resubmitting:** dry run one request of the new shape through the Messages API to avoid validation errors, then check the new batch's status regularly.